The top-level `capabilities.code_execution` field of the Claude Models API reports whether code can call the other tools in a request. It does not say whether the model accepts the code execution tool. As of October 6, 2026, that second answer sat one level deeper, at `capabilities.server_tools.code_execution`. Both `GET /v1/models` and `GET /v1/models/{model_id}` returned the `capabilities.server_tools` object, so the nested path could be read from a model listing or from a single-model lookup.